Two new hires at a logistics company install Claude Code. On his personal laptop, Marcus starts a terminal session and finds a ready list of installable add-ons he never configured. On her company machine, Yuki does the same and Anthropic's list is missing.

Both results can be correct. The list comes from Anthropic's official plugin marketplace, a catalog of plugins, which are directories of skills, agents, hooks, or MCP servers that install as one unit. Claude Code adds that marketplace by itself the first time you start an interactive terminal session, so Marcus had nothing to set up.

The exception is a managed policy. If one blocks the official marketplace, Claude Code doesn't add it. Organizations can allowlist or block marketplaces through managed settings, so Yuki should ask her administrator whether such a policy applies to her machine.